**Fixing a meetup slide**

For a local meetup, a developer is preparing a talk about her board-game café's agent, which has Claude fill in reorder forms on distributor websites. Her draft slide on data handling says, "Zero retention possible, therefore HIPAA too." A friend reading the deck questions the word "therefore."

The agent is built on the browser use tool, which lets Claude read and act on webpages in a browser that the application runs. That tool carries two separate statuses, and one does not follow from the other:

- Zero data retention (ZDR): Eligible, with restrictions that apply to Covered Models.
- HIPAA: Not eligible. The tool is not covered under HIPAA readiness, although requests that include it are not blocked.

She replaces the sentence with these two bullets, so that nobody in the audience infers HIPAA eligibility from ZDR eligibility.